Video Generator, the MegaScenes plugin that turns ordered text cards into an MP4 video, holds the Verified developer tier in the Claude marketplace. That tier is a statement about who made the plugin. According to the marketplace's definition, Verified plugins come from developers whose identity Anthropic has verified, and the developer named for this plugin is MegaScenes.